**Why an employment review session needs research tools**

Web search, internal legal research integrations or team reference materials have to be reachable from the session, because jurisdiction-specific rules get looked up and cited when the review happens. A salary threshold, the enforceability of a restrictive covenant, the timing of final pay, a release consideration period or a country's employment framework is deliberately not written into the skills themselves. This design belongs to Anthropic's Employment Counsel Plugin, `employment-legal`, in anthropics/claude-for-legal, which lists legal research access among its prerequisites.